Access comes first and testing comes last when an application leaves the Anthropic managed Claude offering on Google Cloud. Between those two tasks sit three others: installing the SDK package with the new client, swapping the import and client creation, and reviewing model IDs and features. The final check has two parts, a test request followed by a run of your own code. One more task belongs ahead of the production cutover, which is reading up on the rate limits that Google Cloud manages. Those five steps, plus that reading, take you to Claude Models on Google Cloud (Google managed).